To judge whether a Claude Platform span qualifies for zero data retention (ZDR), look at the feature it came from, since the span inherits that feature's eligibility. Claude Managed Agents doesn't qualify, while `/v1/messages` is the endpoint where eligibility applies. Within those bounds, and subject to the restrictions on Covered Models, OpenTelemetry API tracing is ZDR eligible.